**Q: Zoom Docs API base URL? I assume Docs has its own host, apart from api.zoom.us.**

It does not have a separate host. According to the Zoom Docs reference in the Zoom plugin (Anthropic's knowledge-work-plugins repository), the base URL is `https://api.zoom.us/v2`. What marks an endpoint as belonging to Zoom Docs is the path: every one of the listed paths starts with `/docs/`. A full request URL joins the base URL and the path, for example:

```
POST https://api.zoom.us/v2/docs/files
GET  https://api.zoom.us/v2/docs/exports/{exportId}/status
```

The first request creates a new file, and the second reads the status of a file export.